Elena recently married and asked the help desk at her insurance company to change her work address to her new surname. The technician, Sam, assumes that her entry in the company's Claude organization will simply be relabeled with the new address.

That is not how it works under SCIM provisioning, the Claude Enterprise plan feature that keeps an organization's membership and groups in sync with its identity provider. Updating a member's email creates a new member record. The member with the old email is removed, and a new member with the new email is created. Sam should treat this as a risk to keep in mind before triggering a manual resync, and he should tell Elena what to expect. Afterward he can confirm the result by going to Organization settings > Members and clicking "Export CSV" to download the current membership.